**One of my on-chain transactions shows up in TRES as several pieces: a gas fee, a transfer between our own wallets, and the actual payment. How does the invoice matching skill know which piece to use?**

The tres-invoice-bill-matching skill in the TRES Finance plugin for Claude Code calls those pieces sub-transactions and gives Claude a rule for choosing among them. Gas is skipped, internal transfers are skipped, and the preferred sub-transaction is the one with your wallet on one side and an external counterparty on the other. In your example, that points to the payment itself. When more than one sub-transaction qualifies, as with a swap that has multiple legs, the skill instructs Claude to present them and let you pick one.